**Worked example: one request, revised three times, with a parent organization's key**

A parent organization's key reports Claude usage and cost across its child organizations. An engineer uses one on the cost endpoint (beta header `analytics-usage-cost-2026-08-24`), with cURL's `-g` option so that brackets are sent as written. Only the relevant query parameters appear below.

First attempt, hourly and by model:

```
group_by[]=claude_project_id&group_by[]=model&time_bucket_width=1h
```

The response is a `400`. When a parent key groups by `claude_project_id`, `time_bucket_width` must be `1d` or not set, the range can be at most 31 days, and another dimension such as `model` isn't allowed.

Second attempt:

```
group_by[]=claude_project_id
```

This returns a `400` as well, for a new reason. Grouping on `claude_project_id` or filtering on `claude_project_ids[]` works only when every organization that the request reads has access to project tags, and one of the three children doesn't.

The third attempt names the two organizations that do have access, which leaves the other one out:

```
group_by[]=claude_project_id&organization_ids[]=<org A>&organization_ids[]=<org B>
```

Rows come back, identified by project ID. The parent key can't call Get Chat Project Usage or Get Project Usage, so the engineer gets names with each child organization's Analytics API key.

The names show that one project has two IDs. It was a classic project, the kind that bundles chats, and it was later upgraded. The classic project kept its `claude_proj_` ID, and the upgrade created a project with a separate `chan_` ID. A filter for that project needs an entry for each:

```
claude_project_ids[]=claude_proj_...&claude_project_ids[]=chan_...
```